A new hire at an architecture firm needs permission to call Claude in the firm's Google Cloud project, which uses the Google managed service where Google operates the Claude models. She knows the role she needs is Agent Platform User, and she wants the exact command to request it.

The gcloud CLI, Google Cloud's command-line tool, grants the role like this:

```bash
gcloud projects add-iam-policy-binding PROJECT_ID --member=PRINCIPAL --role=roles/aiplatform.user
```

`PROJECT_ID` is replaced with the project's ID. `PRINCIPAL` is replaced with `user:` followed by her email address, for example `user:you@example.com`. Other forms of `PRINCIPAL` exist as well.

The command changes the project's Identity and Access Management (IAM) policy, and not everyone is allowed to do that. If the new hire isn't, she sends the filled-in command to an admin, who runs it for her.